A board-game publisher keeps its rulebooks as Markdown files. Its developer wants Claude to search them from the command line for outdated card names, open the affected files and fix the wording. He has penciled in two tools to build, one for shell commands and one for file edits.

One declaration on the Claude API covers both. Adding the code execution tool, a server-side tool that works inside a sandboxed container, automatically gives Claude two capabilities. `bash_code_execution` runs shell commands, and `text_editor_code_execution` creates, views and edits files.

```json
{
  "type": "code_execution_20260120",
  "name": "code_execution"
}
```

Neither capability needs its own entry in the `tools` array. When the response comes back, shell output appears in `bash_code_execution_tool_result` blocks, where `return_code` shows success or failure, and file operations are reported in `text_editor_code_execution_tool_result` blocks.